**Q: My program spreadsheet is kind of a mess. There are blank cells, dates typed in different styles, and a couple of satisfaction numbers that look way off. Do I have to catch all of that myself before asking Claude for charts?**

You don't have to find every problem on your own. When you give program data to Claude in the Claude app for visualization, it identifies missing values, inconsistent formats and outliers (values that sit far from the rest of the data). It then suggests fixes before it creates the visualizations. Your blank cells, mixed date styles and odd satisfaction numbers match those three categories. Completeness still helps, because more complete data leads to richer analysis and visualizations, so fill in whichever gaps you can.